Finishing setup of Claude Models on Google Cloud (Anthropic managed) leaves you with a new Anthropic organization, distinct from any that your company had before, including a Claude Enterprise organization. Access held by one of those older organizations isn't enough, because the new organization needs access of its own. This rule concerns the beta features that are open only to selected organizations.